**Q: I just joined a PE ops team and someone mentioned there's a portfolio command in Anthropic's financial-services repo. Is that for rebalancing holdings or something like that?**

No, it is about reviewing how a single portfolio company is doing. The `portfolio` command sits in the private-equity vertical plugin of Anthropic's GitHub repository anthropics/financial-services, in the file `plugins/vertical-plugins/private-equity/commands/portfolio.md`, and its description reads "Review portfolio company performance." The command tells Claude to load the `portfolio-monitoring` skill and analyze the company's performance against plan, covering KPIs (key performance indicators), variances and red flags. The repository's README cautions that nothing in the repository is investment, legal, tax or accounting advice, and that you are responsible for verifying outputs.